**Am I right that one OAuth scope covers both paid and trial subscription lookups in Zoom Commerce?**

Yes. The Zoom plugin for Claude (anthropics/knowledge-work-plugins) lists `zoom_commerce:read:subscription:admin` for every Zoom Commerce Subscription endpoint in its granular OAuth scopes reference. There are five such endpoints: getting subscription details for a given subscription number, getting subscription changes/versions for a given subscription number, getting paid subscriptions for a Zoom partner, getting trial subscriptions for a Zoom partner, and getting trial details for an end customer by their Zoom account number or the trial ID. No write scope appears in that group.